Something has to be ready to receive events before a Claude stream starts, if the Java code intends to rebuild the final message from them. The order in the Anthropic Java SDK is therefore: obtain the collector, open the stream, then hand over each event in turn. Events go in through the `accumulate` method, and the collector itself comes from the static call `MessageAccumulator.create()`.

```java
MessageAccumulator accumulator = MessageAccumulator.create(); // before opening the stream
try (StreamResponse<RawMessageStreamEvent> streamResponse = client.messages().createStreaming(params)) {
    streamResponse.stream()
        .peek(accumulator::accumulate)
        .flatMap(event -> event.contentBlockDelta().stream())
        .flatMap(deltaEvent -> deltaEvent.delta().text().stream())
        .forEach(textDelta -> System.out.print(textDelta.text()));
}
```